**Who keeps Claude's requests away from another organization's tunnel?**

Making sure that Claude's requests go only to tunnels your organization owns is Anthropic's job, as is controlling access to the tunnel. Checking the CA certificate you registered, before any connection is made to the proxy in your network, falls to Anthropic too. These three tasks form Anthropic's column in the shared responsibility model for MCP tunnels on Claude Platform, the research-preview feature for reaching private Model Context Protocol servers.